**Our team assumed everything under `sandbox.network` works from the repo's `.claude/settings.json` in Claude Code. Is that safe to assume?**

Not for every sub-key. The `sandbox.network` object, which controls the hosts, ports, and sockets that sandboxed commands can reach, is accepted in all four kinds of settings file: user (`~/.claude/settings.json`), project (`.claude/settings.json`), local (`.claude/settings.local.json`), and managed (what your organization deploys).

Three sub-keys are narrower than their parent: Claude Code reads `strictAllowlist`, `allowManagedDomainsOnly`, and `tlsTerminate` from fewer sources. Check the individual scope of each before committing it to the repository. Some other sub-keys, including `allowedDomains` and `allowLocalBinding`, can go in any file but carry limits on project and local settings.